**Reading order for the release-by-release change lists**

*Question:* Anthropic's upgrade guide for self-hosted Claude Managed Agents has several headings like "From 0.18.0". I assumed I jump to mine and do only that one. Correct?

*Answer:* Only when yours is the first heading. Begin at the first "From" heading, work through each in order, and finish once you've completed the one that matches the release you have installed.

Two defaults apply to every item that doesn't state its own rule. Do the work ahead of the maintenance window, and make the edits in the new release's files alone. Keep them out of the old files, because the old release won't start when it's given a setting that it doesn't support.